**My ticket-lookup tool returns a big object with dozens of fields and our internal row references. Worth trimming before I hand it back to the agent?**

Yes. A custom tool in Claude Managed Agents (beta) should return only high-signal information. Bloated responses waste context, and they make it harder for Claude to extract what matters. Your code produces the result, so filter it before returning it to the session and keep just the fields Claude needs to determine its next step. Change the identifiers as well: swap the opaque internal references for ones that are semantic and stable, such as slugs or UUIDs. For a ticket lookup, that could be the ticket's slug or UUID together with the few fields relevant to the task.